**I figured newer Claude models would keep every trick the old ones had. So starting the reply for Claude should be fine on the latest releases, right?**

No. That technique is called prefilling: you put the first part of the answer in the `Assistant` turn and Claude continues from it. Support for it ends at Claude 4.6. It isn't available on Claude 4.6, on any later model, or on Claude Mythos Preview.

Code aimed at those models has to control the output format by other means, and there are two. Structured outputs is the choice for JSON that follows a schema, provided your model supports the feature. System prompt instructions are the other route: describe the required format in the system prompt rather than seeding the reply.